A freelance developer has been hired to add appointment texts and phone calls to a salon's booking app. He has never used Twilio and wishes he could borrow the experience of someone who has already made the usual mistakes.

That transfer of experience is the stated purpose of the Claude Code plugin produced by the Feature Factory, the development system that Twilio's Michael Carpenter built with Claude Code. Carpenter says: "The plugin packages hundreds of hours of accumulated Twilio knowledge so any developer can use Claude Code with Twilio and get the benefit of everything the system has ever learned."

The knowledge accumulated because the Feature Factory captures learnings from errors and from every session, and the plugin is the output of that process. Anthropic's Q&A with Carpenter lists 425 API tools packaged into the plugin.